A capacity planner at an insurance firm is estimating how close the company will come to its organization-wide ceiling on input tokens. A large share of its Claude API traffic reads from the cache, so she has to know whether those reads belong in her estimate. According to the Claude API's beta workspace rate limits reference, on current models an organization's input-token limit usually has the type `input_tokens_per_minute_cache_aware`. That rate limiter type does not count cache reads.

Two qualifiers matter for her spreadsheet: the statement covers current models, and it says "usually" rather than always. She should also keep the organization's limit separate from any workspace limit. A workspace limit of type `input_tokens_per_minute` does count cache reads, and it applies alongside the organization's limit.